**Design note: what is left to write once a fixed value is filled in for you**

A field that is required yet allows a single value carries no decision for the caller. Earlier Claude SDK versions gave each such field an enum type with one member. For API version `2026-10-21`, the C#, Go, Java, PHP, and Ruby SDKs make these fields constants and remove the enum types. The JSON sent and read stays the same.

What remains depends on the object's other fields.

**The general case.** In C# SDK v13 the property is a `JsonElement` set by the constructor, replacing v12 enums like `BetaManagedAgentsTextBlockType.Text`. You delete it and keep the rest of the initializer. Nearly all are the `Type` of beta classes under `Anthropic.Models.Beta`: `Agents`, `DeploymentRuns`, `Deployments`, `Dreams`, `Environments`, `MemoryStores`, `Sessions`, `UserProfiles`, and `Vaults`.

**One required property remains.** The C# class gains a constructor for it, so these lines are both valid:

```csharp
new BetaManagedAgentsTextBlock { Text = "Hello Claude!" };
new BetaManagedAgentsTextBlock("Hello Claude!");
```

**Nothing remains.** C# uses an empty call, `new BetaManagedAgentsAlwaysAllowPolicy()`. Go SDK v2 adds a constructor for a struct whose only field was `Type`, such as `NewBetaManagedAgentsAlwaysAllowPolicyParam()`. Go also accepts a pointer to the empty struct as a union member: `OfAlwaysAllow: &anthropic.BetaManagedAgentsAlwaysAllowPolicyParam{}`.

**On the command line.** One flag of the `ant` CLI follows the same idea. `--type` on `ant beta:sessions:resources add` can only be `file`, so v2 makes it optional and supplies the value. Passing `--type file` still works.